**As an admin, I assumed MCP left me blind: employees authorize whatever servers they like and I never get a say. Is there really nothing for this?**

There is. SEP-990, a Model Context Protocol (MCP) proposal created on 2025-06-04, describes an extension that gives enterprise admins visibility into which MCP servers can be used within the organization, and control over it. The design places your identity provider (IdP) in the authorization path, where it evaluates policy before issuing the token that the client presents to the MCP authorization server.

Keep in mind that this is a profile that MCP clients opt in to, for use under an enterprise IdP. Also, SEP-990 is a Final proposal kept as a historical record, so confirm present requirements in the current MCP specification and its changelog.